The person who administers Claude Platform for a museum audio-guide company wants a weekly report of the team's keys posted to a chat channel. Copying rows out of the Claude Console is tedious, and he wonders whether a script would receive the actual secrets.

Organization admins can automate key management with the Admin API, which has endpoints such as List API Keys and Retrieve API Key. For each key's secret, the response holds only a partly hidden hint. The full secret is never returned. The report can use `status` as well: a disabled key shows `"inactive"`, a re-enabled one `"active"`, and a deleted key remains in List API Keys as `"archived"`.

An Admin API key is the kind of key that manages an organization, while a Developer API key calls Claude. Admin API requests refuse the `anthropic-workspace-id` header, so his script leaves it out.